**Running /launch-design-process on a new launch**

The `/launch-design-process` command runs a skill you saved in Claude from an earlier launch design. A skill is a process written down for Claude. For your next launch, start a new chat in the brand project, which keeps your reusable brand files and instructions in one place. Name the launch and type `/launch-design-process`. Claude can apply the same process to the new launch.